During code review on an amateur sports league scheduler, a teammate suggests deleting one line from the request settings. The app runs on `claude-sonnet-5-6`, which retains earlier reasoning on its own, so spelling that out seems redundant.

```python
{"type": "clear_thinking_20251015", "keep": "all"}  # current
{"type": "clear_thinking_20251015"}                 # proposed
```

The proposed edit would change behavior. This strategy, thinking block clearing, belongs to the context editing beta on the Claude API (header `context-management-2025-06-27`). A request that includes it without `keep` receives `{type: "thinking_turns", value: 1}` on every model, even one whose own default keeps all thinking.

The per-model default applies only when the strategy is absent from the request. Claude Sonnet 4.6 and later then keep all prior thinking, while Claude Sonnet 4.5 and earlier keep it only for the turn in progress. To retain everything on `claude-sonnet-5-6`, the team can leave `"keep": "all"` in place or remove the entire edit.